**Q: I added a new domain to an agent's web settings, and our self-hosted Claude Managed Agents server won't save the agent. Why would it reject that? And what about agents we created earlier?**

The server refuses to save any agent that conflicts with its server-wide web tool limits, which come from `web_tools.allowed_domains`, `web_tools.blocked_domains` and `web_tools.max_content_tokens`. An agent that lists a domain the server doesn't allow is one such conflict, and that matches what you describe. Compare the agent's domains with the server's limits and change the agent to fit. Agents that already exist need your attention too: if one conflicts with the limits, update it before you start sessions with it.